**The maintenance role in the Enterprise Frontier Safeguards S3 setup has a delete permission, which caught my eye. Can it permanently remove data? And why can it list multipart uploads?**

It can only soft-delete. The `anthropic-maintenance` policy in Claude Platform's Enterprise Frontier Safeguards (EFS) Terraform setup file grants `s3:DeleteObject` and never `s3:DeleteObjectVersion`, so the role does not remove an object version. It reads, writes and soft-deletes under `slab/`, `media/`, `slab-manifest/` and their `safeguards-data/` copies. It also reads inventory reports and the bucket configuration, and uses the KMS key through S3 with `kms:GenerateDataKey` and `kms:Decrypt`.

As for `s3:ListBucketMultipartUploads`, Anthropic did not make that call when the setup file was written. The permission is granted so that a later use needs no update to your setup.